**Q: How do I stop Claude Desktop from updating itself so that it stays matched to our SSH hosts? Security patches still come through, I hope?**

Set `disableAutoUpdates` to `true` and distribute new releases yourself. Security patches don't bypass the hold: Claude Desktop fetches no updates, security fixes included, until you distribute them.

Place the key with care:

* Put every other app-behavior key that your devices use, such as a proxy key or `claudeCodeProcessWrapperEnabled`, in the same profile or policy.
* If you use a bootstrap server or the Enterprise Admin Console, set `disableAutoUpdates` there too.

For each new release, install and check its remote server and Claude Code on every host before you update devices.